A consultant auditing a nonprofit's Slack setup has a list of workspace codes copied from Slack and a Terraform state full of different-looking identifiers. He needs to match them up.

The `anthropic_beta_claude_tag_slack_workspace` resource in the Anthropic Terraform provider carries both. Its required `id` is the workspace's identifier and starts with `slws_`, as in `slws_01Hq8TzW5mKc2YbX7vNd4RfJ`. Its `slack` attribute holds Slack's own identifier in a single nested field, `workspace_id`, a string that starts with `T`, such as `T0123ABCD`.

The `slack` attribute is read-only, so the consultant does not write it in the configuration. For each resource he reads `slack.workspace_id` and compares it with the `T` codes on his list, which pairs every `slws_` identifier with the workspace as Slack knows it.